**After a worker process shuts down mid-call**

A worker process goes down while an async tool call is running, and the saved conversation is picked up the next day. Its history tells Claude the job is still `running`, so Claude may wait indefinitely on it. The Claude API will not force the call closed. If the job's true outcome is still obtainable, the application sends that. Otherwise it closes the call by writing a `failed` result.